An office administrator keeps a shared calendar that drifts out of step with Zoom, because hosts add, move and drop calls without telling him. He asks a colleague which notifications a small sync service should listen for.

The meeting-lifecycle example in the partner-built Zoom plugin (anthropics/knowledge-work-plugins) lists the key Zoom meeting webhook events, which are real-time notifications delivered to a server. The event `meeting.created` fires when a meeting is created, `meeting.updated` fires when meeting details change, and `meeting.deleted` fires when a meeting is deleted. Two more follow the call itself: `meeting.started` fires when the meeting begins, and `meeting.ended` fires when it ends.

The first three cover the additions, moves and removals that his calendar misses. The last two let the service mark a call as running or finished.